**A teammate says we have to install python-docx and openpyxl in Claude's code execution sandbox before it can produce our monthly report files. True?**

No. Both come pre-installed in the container used by the Claude API's code execution tool, so there is no install step. The complete file-processing list is:

- openpyxl
- xlsxwriter
- pypdf
- pdfplumber
- python-docx
- python-pptx
- pillow

Claude can import any of these in the code it runs for your report. Your teammate's step wouldn't work anyway, because the sandbox has no internet access and packages can't be installed at runtime. If your report pipeline depends on a file library missing from this list, ask Claude to do the job with one of the seven above.